Create Workspace and Update Workspace requests in Claude Platform's Admin API both accept a `data_residency` object. Inside it go `allowed_inference_geos`, which restricts the geographies where the workspace may run model inference, and `default_inference_geo`, the fallback for requests that omit `inference_geo`. In an Update Workspace request, leaving a field out preserves its current value. The default must be one of the allowed geos. These settings are not configurable on Claude Models on Google Cloud (Anthropic managed).